Every month Oren, a platform engineer, pastes the same long prompt to get a multi-agent review of his team's release notes. Teammates keep asking him for a copy, and the copies have begun to drift apart.

Claude Code dynamic workflows give him something better to share. The orchestration script Claude writes for a workflow is a JavaScript file on disk, and the `Workflow` tool result includes a path to the persisted script. Oren can read that file, edit it, and save it into the project's workflows directory:

```
.claude/workflows/
```

Once he commits it, anyone working in that project, or any agent, can re-run the same orchestration by name. The review stages then live in one versioned file that the whole team uses.